The troubleshooting table in the HD video resolution guide of the Zoom plugin for Claude covers two cases where HD works only partly. If 720p works but 1080p doesn't, the cause given is that only one 1080p stream is allowed, and the solution is to check concurrent streams. If HD works in development but not in production, the cause given is different CORS headers, and the solution is to verify the production headers.